`autoContinueAtUsageLimit`, the Claude Code setting (v2.1.234 or later) that resumes a task after a claude.ai usage limit resets, is read from three places only: user settings (`~/.claude/settings.json`), the `--settings` flag, and managed settings that an organization deploys. Project settings (`.claude/settings.json`) and local settings (`.claude/settings.local.json`) get special handling. If none of the three recognized places sets the key and a project or local file does, Claude Code turns automatic continue off. It does not ignore that entry.